The top-level `id` of a Claude Managed Agents webhook belongs to the event, not to the individual delivery. Every retry carries it unchanged, which makes it the key to deduplicate on. In this Python Flask fragment, `event` comes from the beta method `client.beta.webhooks.unwrap()` and `seen_event_ids` is the application's own collection of IDs already handled:

```python
if event.id in seen_event_ids:  # dedupe retries - id is per-event, not per-delivery
    return "", 204
seen_event_ids.add(event.id)
```